**Worked example: classifying five cookies seen on Anthropic websites**

Priya is curious about five cookie names and sorts them into Anthropic's categories: Necessary (cannot be refused), Analytics and Marketing.

**`lastActiveOrg`** is a first-party preference cookie on anthropic.com and claude.ai, so it is necessary. It lasts 1 year, as do the other first-party preference cookies: `CH-prefers-color-scheme` (anthropic.com, claude.ai, console.anthropic.com), `console-sidebar-expanded` (anthropic.com, claude.ai) and `user-sidebar-visible-on-load` (claude.ai).

**`YSC`** comes from YouTube, and Priya guesses marketing. Anthropic lists it as necessary, lasting for the session, on `.anthropic.com` and `.claude.com`. YouTube's other cookies there are necessary too: `__Secure-YEC` and `__Secure-YENID` last 13 months, while `__Secure-ROLLOUT_TOKEN`, `__Secure-YNID`, `VISITOR_INFO1_LIVE` and `VISITOR_PRIVACY_METADATA` last 6 months.

**`li_giant`** is LinkedIn's 7-day cookie for conversion tracking analytics, which places it under Analytics. That category also holds LinkedIn's `oribi_cookie_test` (session, conversion tracking analytics), `oribili_user_guid` (1 year) and `ln_or` (1 day), various Google Analytics cookies, and the first-party `ajs_anonymous_id` and `ajs_user_id` (1 year).

**`guest_id`** is a Twitter marketing cookie on `.twitter.com` with a 348-day lifespan, shared by `guest_id_ads`, `guest_id_marketing` and `personalization_id`. Twitter's `muc` and `muc_ads` on `.t.co` last 400 days.

**`_uetsid`** is a Microsoft marketing cookie on claude.ai and claude.com that lasts 1 day. Its companions on those domains are `_uetvid` (390 days) and `_uetmsclkid` (90 days), and `MUID` on bing.com lasts 390 days.

Priya's tally is two necessary cookies, one analytics cookie and two marketing cookies.